**Q: We want a Terraform check that tells us whether our Bedrock agent can run shell commands or edit files. I believe each of those tools reports both an on/off flag and a permission setting. True?**

True. In the `anthropic_beta_bedrock_agent` data source of the Anthropic Terraform provider, which reads a Managed Agents agent on Amazon Bedrock, the `bash` and `edit` configurations under `tools.agent_toolset_20260401.configs` each expose the same two read-only attributes. `enabled` is a Boolean, and `permission_policy` is a nested object giving the permission policy for tool execution.

```
tools.agent_toolset_20260401.configs.bash.enabled
tools.agent_toolset_20260401.configs.bash.permission_policy
tools.agent_toolset_20260401.configs.edit.enabled
tools.agent_toolset_20260401.configs.edit.permission_policy
```

Since `bash` and `edit` are separate entries, your check reads each tool's `enabled` flag and `permission_policy` on its own.